`plugins_used_count` and `distinct_plugins_used_count` sit in `cowork_metrics` in the Claude API's List User Activity response (`GET /v1/organizations/analytics/users`; Claude Enterprise plan, `read:analytics` scope). The first is the total number of plugin invocations in Cowork sessions, and the second is the number of distinct plugins used. Both are null while Cowork plugin-use metrics are not enabled for the organization. `distinct_plugins_used_count` is also approximate (typical error under 2%) when a date range is requested, and null on aggregated rows where a distinct count cannot be computed.